**Prerequisites for async tools in Claude Managed Agents**

Async tools, the beta Claude Managed Agents feature that lets an agent keep working while its tool calls run, have four requirements:

* A configured agent whose model supports async tools
* A supported model on each predefined agent that the agent lists for subagents or workflows
* An agent environment
* The latest version of the SDK or the CLI

The model requirement therefore reaches past the main agent to every predefined agent it lists for those two purposes.